**`total` and `total_at_least` in `Artifact` list results**

`total` is a number in the list result of the `Artifact` tool in the TypeScript Agent SDK. It counts the artifacts that match the listed scope, including those beyond `limit`, so it can exceed the number of rows returned. `total_at_least` qualifies that count: when it is set, `total` is only a lower bound and more artifacts may exist. Both fields require Agent SDK v0.3.292 or later.

```typescript
// part of the list branch of ArtifactOutput
total?: number;
total_at_least?: true;
```